Next quarter a library's event-listing importer is due to move from Claude Sonnet 5.5 to Claude Sonnet 5.6. One field has never caused trouble, so nobody planned to touch it:

```json
"room": { "type": "string", "nullable": true }
```

The keyword `nullable` comes from OpenAPI and isn't part of JSON Schema. Structured outputs on Claude 5.5 and earlier models accepts most such nonstandard keywords, which explains the quiet history. Models later than Claude 5.5 return an error, so these keywords shouldn't be relied on.

A JSON Schema type array expresses the same intent:

```json
"room": { "type": ["string", "null"] }
```

While the importer still runs on Claude Sonnet 5.5, each field written this way counts toward the limit of 16 union-type parameters across all strict schemas in a request.